**One machine name for both SSH and terminal sessions**

A session started with the Claude Code CLI on a remote machine and a Claude Desktop SSH session to that same machine can report the same machine name. With default settings the name is visible in three places in the OpenTelemetry export: events, metric datapoints and the resource block. This is the result of putting a `host.name` pair, such as `host.name=build-7`, in `OTEL_RESOURCE_ATTRIBUTES` in that machine's managed settings file.